A first-year advisor is leading a review alone and tends to run long. She wants a schedule for the meeting and a few things to say. The prep doc from the `/pre-meeting` skill in Anthropic's Claude for Financial Advisors plugin proposes a 30-45 minute agenda with time boxes. It also gives 3-5 talking points in plain English about the portfolio or the markets, plus likely client questions with suggested framing. Personal talking points are kept elsewhere in the doc, under Relationship Signals.

The last numbered part holds draft Action Items, which are next steps to confirm with the client. Where nobody has set an owner or a due date, the entry reads "— confirm in meeting". The skill tells Claude never to fill in a name or date that it assigned, so she settles those in the room.